For charts and intraday information on Indonesian stocks and indices, Claude can call tools named `intraday`, `intraday-data`, `intraday-index`, `chart`, `chart-indicator` and `index-chart`. There are also three tools whose names carry a batch prefix: `batch-order-book`, `batch-intraday-index` and `batch-intraday-data`. All nine are among the tools listed for the Invezgo connector in the Claude marketplace.